To process raw mixed audio, the Linux bot example for the Zoom Video SDK in the Zoom plugin from anthropics/knowledge-work-plugins reads an `AudioRawData*` with `GetBuffer()`, `GetBufferLen()` and `GetSampleRate()` inside `onMixedAudioRawDataReceived(AudioRawData* data)`. Raw audio callbacks are enabled by calling `subscribe()` on the helper returned by `getAudioHelper()`, right after `startAudio()`. The example places both calls in the delegate method `onSessionJoin`.

```cpp
audio->startAudio();
audio->subscribe();
```